**`requires_action` stays visible at the spend cap**

`requires_action` signals a pending request that your application has to answer in Claude Managed Agents (beta). In a multiagent session, it takes precedence over `budget_reached`, the state of a thread paused by the session's dollar cap. With one thread in each state, the session as a whole reports `requires_action`. The request remains open and must be answered. The budget does not block that answer, because it is a settle event, one that resolves work already in progress, such as `user.tool_confirmation` or `user.custom_tool_result`.